The prospect-intake skill in Anthropic's Claude for Financial Advisors plugin reads a prospective client's statements in parallel, one `statement-extract` subagent per file, and gives a reason. According to the skill, "Reading a stack of statements one after another is the slowest part of this skill, and it gets slower the bigger the pile — which is exactly when the advisor is waiting longest." Concurrent dispatch in a single message is the skill's answer to that delay.